**I've built a few agents already. Does the Anthropic and Asana webinar get into how to structure them?**

It does. One of the four listed topics in "How Anthropic and Asana transform work at scale with AI agents" is "Agent architecture in practice." That topic covers design patterns that work, and the description names orchestrator-worker models as an example of such a pattern. It also addresses selection, meaning when to use each approach. The webinar is available on demand on claude.com, concerns Claude-powered AI agents, and features Tony Chang, AI Studio Product Lead at Asana, along with Janak Sevak of Applied AI at Anthropic.